Thirty-five characters of English come to about ten units of text on earlier Claude models, the ones that came before the newer tokenizer used by Claude 4.7 and later models and Claude Mythos Preview. Those units are tokens, and the arithmetic rests on approximately 3.5 English characters per token. Switching the language or the model can change how many characters a token covers, so the 3.5 rule of thumb should not be carried over to every Claude model or every language.